**Why the order matters: the six-step shutdown in Claude Managed Agents, annotated**

Each step in stopping a running agent on Claude Managed Agents (beta) closes a gap that the earlier steps leave.

1. **Send `user.interrupt` by itself.** The model response ends immediately, though a tool call in progress can complete first. Nothing that the agent already did or sent is reversed.
2. **Pause the deployment of a scheduled agent.** Otherwise a new scheduled run can start. A pause still allows manual runs, and archiving the deployment ends the schedule permanently. Neither action stops sessions that are already running, and archiving the agent does not stop them either, which is why the interrupt is needed.
3. **Rotate any key that might be exposed, at the service that issued it.** Archiving or deleting a vault or credential removes the secret from running sessions without a restart, but allow for a delay. Those sessions keep running and need their own interrupt, and a token the agent already fetched with the secret stays in the sandbox.
4. **If workflow runs are open, send a `user.message` asking the agent to stop them.** An interrupt ends no workflow run, and an open run can keep the session `running`.
5. **Wait for `idle`.** A running session cannot be archived or deleted. An idle session resumes on your next message.
6. **Archive or delete the session.** Archiving blocks new events and keeps the history. Deleting is permanent and removes the record, the events and the sandbox, so reserve it for the time when the history is no longer needed.